Graphical output, a viewer for results over the Files/Sessions API, or a means of interacting with the agent can be added after an agent is built on Claude Managed Agents. Such a generated interface is a tailored extension, proposed only where it fits the need and built by Claude Code in a later, follow-up session. For a minimal view of spec and status, the generated agent-overview page already serves. Together these form the internal surface option of Anthropic's launch-your-agent skill.